Nothing has been run yet, but the founder of a greeting-card verse generator wants a dollar figure before approving a round of speed experiments on the Claude API. The developer's only numbers are prices remembered from months ago. Pricing a measured latency search, in which many changes are weighed on the project's eval of scored tasks, begins by fetching the current Models Overview and Pricing documentation. At this stage no measured cost exists, so token counts come from the app's logs or from its code. The developer prices the plan from those counts, gives the result as a range, and says plainly that the range is an estimate. Measured figures replace it later, once the baseline run of the current setup has finished.